**Need a specialist helper in Claude Code with different tools and a different model for one job. Can an output style do that?**

That's a job for a subagent. In Claude Code, a subagent is a helper for a focused task, with its own instructions, its own model, and its own tools. It works in a separate context under its own system prompt, and it hands a summary back to your conversation.

An output style addresses a different need. It is a set of instructions that changes Claude's role, tone, and response format for every response in your session. Choose an output style when you want the main conversation to sound or behave differently throughout, and a subagent when you want a focused task handled apart from that conversation.